**The four CRD status patches**

These commands record `v1beta1` as the only stored version of each Agent Sandbox custom resource definition (CRD) in the self-hosted Claude Managed Agents migration. Without them, later GKE versions refuse new sandboxes. Run them once per cluster, and never before every object is stored as `v1beta1`.

```bash
kubectl patch crd sandboxes.agents.x-k8s.io --subresource=status \
  --type=merge -p '{"status":{"storedVersions":["v1beta1"]}}'
kubectl patch crd sandboxclaims.extensions.agents.x-k8s.io --subresource=status \
  --type=merge -p '{"status":{"storedVersions":["v1beta1"]}}'
kubectl patch crd sandboxtemplates.extensions.agents.x-k8s.io --subresource=status \
  --type=merge -p '{"status":{"storedVersions":["v1beta1"]}}'
kubectl patch crd sandboxwarmpools.extensions.agents.x-k8s.io --subresource=status \
  --type=merge -p '{"status":{"storedVersions":["v1beta1"]}}'
```